**I'm new to Claude Code, and the feedback survey offered to share my transcript. What else gets uploaded if I say yes?**

Since Claude Code 2.1.224, agreeing to the transcript share also uploads the model settings of your last request. These are the system prompt, the tool definitions and the model parameters. Note that the system prompt includes your `CLAUDE.md` instructions, so they are part of the upload. This happens only with your consent. Secrets are redacted just as they were before the change. When a share turns out too large, the model-settings fields are the first to be dropped.